`/setup-zoom-webhooks` and `/setup-zoom-websockets` are the two slash workflows for event delivery in the Zoom plugin for Claude (`partner-built/zoom-plugin`). `/setup-zoom-webhooks` sets up Zoom webhook subscriptions, signature verification and handlers. `/setup-zoom-websockets` sets up Zoom WebSocket event delivery, and it is meant for cases where that fits better than webhooks. Their skills are `skills/webhooks/SKILL.md` and `skills/websockets/SKILL.md`.